**A cheaper route than adding a worker model**

Before building an orchestrator, where one model delegates to another, consider what Anthropic measured for wide information gathering on the Claude Platform. One configuration equaled an orchestrator with a Claude Sonnet 5 worker while costing 29% less, and it cut time per problem from 7.9 minutes at the default effort to 4.5. The test was DeepWideSearch, 220 questions in 15 domains that mix many-row collection with multi-hop retrieval, at 3 runs per configuration. The configuration was a single model, Claude Fable 5, with effort (the cost-for-intelligence setting) at `low`.